The standard proxy template at a construction-equipment rental firm caps how long a connection may last and how much data it may carry. A developer is drafting the ticket that moves the firm's dispatch assistant, already live on an MCP tunnel in Claude Enterprise, behind that HTTP forward proxy.

The ticket needs three requests. First, the network team applies the required forward proxy settings for MCP tunnels. Second, it lifts both caps for this connection: no time limit and no size limit, a rule that holds for every forward proxy regardless of make. Third, because this tunnel stack is already running, the team leaves the direct route to Anthropic open for now.

That route can close only after the tunnel client's `doctor` command, which shows how the client connects to Anthropic, confirms forward proxy use. A client still missing the proxy's address would otherwise lose its connection.